**Waiting in the Anthropic C# SDK: three limits on time**

A C# program that calls the Claude API can wait in three places: for a complete response, for the next chunk of a stream, and between retry attempts. The Anthropic C# SDK governs each one separately.

The wait for a complete response is the request timeout. Non-streaming requests get 10 minutes by default, but the figure depends on `MaxTokens`. When `MaxTokens` is under 20,000, the default shrinks and can be as low as 30 seconds. The `Timeout` option, a `TimeSpan`, replaces the default for a whole client or for a single call.

```csharp
using System;
using Anthropic;
using Anthropic.Models.Messages;

AnthropicClient client = new() { Timeout = TimeSpan.FromSeconds(42) };

MessageCreateParams parameters = new()
{
    MaxTokens = 1024,
    Messages = [new UserMessageParam { Content = "Hello, Claude" }],
    Model = Model.ClaudeOpus5_6,
};

var message = await client
    .WithOptions(options => options with { Timeout = TimeSpan.FromSeconds(90) })
    .Messages.Create(parameters);
```

Here the client carries 42 seconds, while this one request is allowed 90.

The wait for the next chunk applies to a stream that has already started. After 5 minutes without data, such a stream fails by default. A different option, `StreamIdleTimeout`, moves this limit. It can be set on the `AnthropicClient` or inside `WithOptions`, and assigning `Timeout.InfiniteTimeSpan` removes the limit.

The wait between attempts arises when the SDK retries a failed request. A `retry-after` response header tells the SDK how long to pause, and without it the SDK uses a short exponential backoff. Whether a retry happens at all can also come from a header: when a response includes `x-should-retry` with `true` or `false`, the SDK follows that value and not the status code.